A contractor writing a log collector starts with a fixed list of allowed event names and throws an error on anything else. That design will lose data from the Claude for Government Compliance API, the read-only endpoint for administrative audit events. New event types may be added over time, so a collector should forward a type that it doesn't recognize and not reject it.

The names follow a predictable pattern. Each event's `type` uses a dotted `resource.action` convention: the part before the dot is the thing affected and the part after it is what happened, as in `user.signed_in`, `org.renamed`, or `api_key.revoked`. The contractor can group events by the resource prefix for dashboards and let every event, familiar or not, pass through to the agency's SIEM (its security log platform).